A startup founder handling product reviews herself asks why an AI reviewer will tell her a launch is blocked but won't simply tell her it is fine to ship. To her it looks like an extra step.

The launch-review skill in Anthropic's claude-for-legal repository, part of the product-legal plugin, gives its reason in the message it has Claude show to users whose configured role is Non-lawyer: "Clearing a launch is a legal act — once the product ships, the company is committed to the legal posture documented here."

Because of that commitment, the skill gates the two clearing calls, "Clear to ship" and "Ship with conditions," behind an explicit yes to the question of whether she has reviewed the launch with an attorney. "Blocked pending X" and "Needs escalation" are review calls rather than clearances, so they don't require the gate.